Knowing which matter is currently active in Anthropic's claude-for-legal product-legal plugin takes a look at one place only, because the plugin keeps no separate state file. Running `/product-legal:matter-workspace switch <slug>` rewrites a single line of text, and `/product-legal:matter-workspace none` changes that same line's value to `none — practice-level context only`. The line in question is `Active matter:`, found in the practice-level CLAUDE.md beneath the `## Matter workspaces` heading.